A mobile developer has just approved her agent's request for network access in an OpenShell sandbox and wonders whether it can try again right away. NVIDIA's OpenShell Policy Advisor guide (v0.1.2) ties the answer to the `policy_reloaded` field returned by `GET /v1/proposals/{chunk_id}/wait`.

With `status: "approved"` and `policy_reloaded: true`, the merged policy is already loaded and the agent retries the denied action. If it still fails with `policy_denied`, the agent re-reads the denial, since its rule may not match. Any other failure is surfaced to the user.

With `policy_reloaded: false`, the approval landed but the local sandbox has not observed the reload within the wait window. The agent re-issues the same `/wait` call once with `timeout=30`. If the value is still false, it surfaces the issue to the user rather than retrying blind or looping tightly.